Release 0.16.0 marks a boundary for data safety in self-hosted Claude Managed Agents on Kubernetes. An upgrade that starts from that release or any earlier one can permanently delete the `/workspace` volumes of sessions that were deleted or that were lost in a restore. To keep files from those volumes, copy them out with your own Kubernetes tools. The copying must be finished while the old release is still running.